A restaurant group uses an agent to update its website's long menu file. After switching the agent from Claude Fable 5 to Claude Fable 5.1, the developer notices that changing one price takes longer and uses more output tokens, although the finished file looks right.

The cause is how the edit gets made. Compared with Claude Fable 5, Claude Fable 5.1 is more prone to write out a whole text file again where a targeted edit, touching only the affected lines, would do. The file that results is usually the same either way, so the symptom appears in time and token counts.

A rewrite costs more unless the file is short or most of it is changing. One price in a long menu meets neither condition. An instruction appended to the system prompt or first user message, asking for surgical edits, makes Claude Fable 5.1 behave like Claude Fable 5 on small and medium changes.